Tomasz administers the firewall at a university lab. Handed a list of hostnames for Claude Desktop on third-party (3P), he starts capturing traffic to work out which URL paths the app requests, expecting to write one rule per path.

He can stop capturing. On the perimeter firewall, HTTPS traffic for Claude Desktop on 3P is allowlisted by hostname (SNI, the server name that a client sends when it opens a TLS connection). Path-level rules aren't required.

For hosts that Anthropic's documentation spells out by name, such as `downloads.claude.ai`, the traffic is HTTPS on port 443 unless the entry says otherwise. Plugin updates over SSH are one such exception. URLs that Tomasz's colleagues configure themselves, such as `inferenceGatewayBaseUrl`, are a separate case, because they can name another port. His rule for the download host is therefore just `downloads.claude.ai` over HTTPS on 443.